# Independent handling of requests in the Message Batches API

In the Message Batches API, each Claude Messages request inside a batch is processed on its own, independently of the other requests submitted with it. A practical result is that the requests do not have to resemble each other. One batch may contain a vision request, a multi-turn conversation, a request with a system message, and a request that uses extended thinking, all side by side.